Kofi administers desktops for a travel agency and has just enabled work-account sign-in for Claude. He distributed the tenant and client IDs, left the flow setting untouched, and tested it himself. Microsoft refused the sign-in.

Leaving `inferenceFoundryAuthFlow` unset means Claude Desktop on 3P (third-party) with Microsoft Foundry uses the device-code flow, which is the default for in-app Entra ID sign-in. In that flow the app displays a short verification code and opens the Microsoft sign-in page in the default browser, where the user enters the code and approves access.

The device-code flow depends on one setting in the Entra ID app registration. Under **Authentication**, **Allow public client flows** must be enabled, because Entra ID rejects device-code sign-in without it. Kofi should open the registration in the Microsoft Entra admin center, enable that setting, and try again.